**Worked example: one report generator, three clouds**

A company writes very long reports with Claude and deploys to three places: Amazon Bedrock, Claude Platform on AWS, and Microsoft Foundry (hosted on Azure). Reports exceed what one request can produce, so the team plans to adopt Resumable Messages, the beta Messages API feature that finishes a paused turn in a later request using a resumption token. They want one model that is listed on all three.

First they write down each platform's beta list by family.

| Family | Amazon Bedrock | Claude Platform on AWS | Microsoft Foundry (hosted on Azure) |
| --- | --- | --- | --- |
| Claude Fable | 5.1, 5 | 5.2, 5.1, 5 | None |
| Claude Mythos | 5.1, 5 | None | None |
| Claude Opus | 5.5, 5, 4.8 | 5.6, 5.5, 5, 4.8 | 5.5, 5, 4.8 |
| Claude Sonnet | 5.5, 5 | 5.6, 5.5, 5 | 5.6, 5.5, 5 |
| Claude Haiku | 5.5 | 5.5 | 5.5 |

Next they eliminate. Mythos drops out because only Amazon Bedrock, of these three, lists it. Fable drops out because the Azure-hosted Foundry offering has none. Claude Opus 5.6 appears in the middle column alone, and Claude Sonnet 5.6 is missing from Amazon Bedrock.

Six candidates survive: Claude Opus 5.5, Claude Opus 5, Claude Opus 4.8, Claude Sonnet 5.5, Claude Sonnet 5, and Claude Haiku 5.5. The team selects Claude Opus 5.5. They also note one limit on the Amazon Bedrock deployment, namely that Resumable Messages aren't offered in AWS GovCloud.